A mobile developer named Yusuf brings several months-old coding sessions into the desktop app on his work laptop. Soon afterward they are gone, although he expected the clock to start on the day he brought them in.

His company uses Claude Desktop on third-party (3P) with `codeSessionRetentionDays` set, which deletes Code sessions after a number of days without activity. Idle time counts from the session's last activity or from when the app imported the session, whichever is later. Before Claude Desktop 6.28899.6, however, the app can delete an imported Code session soon after the import if the session's last activity is older than the period.

Yusuf's laptop runs one of those earlier versions. Where `codeSessionRetentionDays` is set, checking that the app is on 6.28899.6 or later before importing old Code sessions avoids this early deletion, which can't be undone.